One message containing only tool calls is what Claude is told to produce when it creates a branch (if on main), commits, pushes and opens a pull request through Anthropic's commit-commands plugin. The instruction points out that Claude can call several tools in one response and requires every step to happen in that single message. Other tools, other actions and any additional text or messages are ruled out. This requirement is the fifth and last item in the task list of the `/commit-push-pr` command.